**Q: When another participant switches their camera on or off in a Zoom Video SDK session, how does a React app react to that?**

It listens for `peer-video-state-change`. In the React example of the partner-built Zoom plugin (anthropics/knowledge-work-plugins repository), the handler receives `{ action, userId }`. When `action === 'Start'`, it attaches that user's video at 360p and appends the returned element to a container ref; for any other action it detaches the video.

```typescript
const handleVideoChange = async (payload: { action: string; userId: number }) => {
  const { action, userId } = payload;
  if (action === 'Start') {
    const element = await stream.attachVideo(userId, VideoQuality.Video_360P);
    videoContainerRef.current?.appendChild(element);
  } else {
    await stream.detachVideo(userId);
  }
};

client.on('peer-video-state-change', handleVideoChange);
```

The surrounding effect registers the handler only once both `client` and `stream` exist. Its cleanup removes it with `client.off('peer-video-state-change', handleVideoChange)`.